**Isn't it simpler to hand every agent the full toolset and let it figure things out?**

Claude Managed Agents (beta) offers another shape: specialists with narrow prompts and narrow tool sets are a good use of a multiagent session, in place of one agent carrying every tool. Each agent on the coordinator's roster uses the tools in its own config. With the Python SDK, a reviewer can be limited to three tools:

```python
tools=[{"type": "agent_toolset_20260401",
        "default_config": {"enabled": False, "permission_policy": {"type": "auto"}},
        "configs": [{"name": n, "enabled": True} for n in ("read", "glob", "grep")]}]
```

A separate test writer gets the tools for writing and running tests. Keep small single-step tasks with the coordinator, since every delegation costs a round-trip and a re-briefing.